**Q: Knowing which tool a company uses is one thing, but a customized plugin may need the actual workspace or project ID. Where is the customizer supposed to find that?**

The cowork-plugin-customizer skill's `search-strategies.md` reference, in Anthropic's knowledge-work-plugins repository, handles this under "Finding Organization Values". For workspace/project IDs it makes two suggestions: search for existing integrations or bookmarked links, and look for admin or setup documentation.

This category differs from the others in the file because it gives no quoted keywords. The team conventions category, for comparison, supplies literal queries such as "story points" OR "estimation", while the workspace/project IDs category describes what kind of material to search for.